**Q: Run history is clean. Sessions still don't start on schedule. Self-hosted Claude Managed Agents. Anything outside the scheduled deployment that explains it?**

Two causes sit on the server side, and both are worth checking when the runs report no error.

The first is availability. Servers that were busy or down cause late and skipped runs, so compare the gaps with any period of heavy load or downtime.

The second is authorization. A server that uses your own authorization service doesn't run schedules, so if your install is set up that way, that explains the missing sessions.

If an error does appear in the runs, the fix depends instead on whether the scheduled deployment is paused, archived or active.